The `web-fetch` subagent, which Claude Code uses to read web pages for Claude, runs by default on the model that the `haiku` model alias points to. If the subagent can't use that model, such as when your `availableModels` allowlist leaves it out, it runs on the same model as the conversation that started it. To choose the model yourself, configure Claude Code to run every subagent on one model.